Fetching GitHub's identity token from a shell step takes a URL to call, a bearer credential and an audience. In a Claude Workload Identity Federation workflow, you choose the audience, here `https://api.anthropic.com`, and pass it as a query parameter. The GitHub Actions runner supplies the other two inside the job as environment variables: `ACTIONS_ID_TOKEN_REQUEST_URL` and `ACTIONS_ID_TOKEN_REQUEST_TOKEN`. With `id-token: write` granted, this step stores the returned JSON Web Token in `/tmp/gha-jwt`:

```yaml
- name: Fetch GitHub OIDC token
  run: |
    curl -sS -H "Authorization: Bearer $ACTIONS_ID_TOKEN_REQUEST_TOKEN" \
      "$ACTIONS_ID_TOKEN_REQUEST_URL&audience=https://api.anthropic.com" \
      | jq -r .value > /tmp/gha-jwt
```